**`SessionResult`: per-session measurements**

`SessionResult` is the Python namedtuple that the Claude Cookbook context engineering example (March 20, 2026) fills for each agent session on the Claude API, so that context-management strategies can be compared. `token_trajectory` lists (turn, total context tokens) pairs. `events` describes compaction and clearing events. `tool_counts` maps each tool name to its call count, and `file_reads` holds (turn, path) for every `read_file` call. `hit_limit` is True if the session stopped because it hit the context window.

```python
SessionResult = namedtuple(
    "SessionResult",
    [
        "messages",
        "notes",
        "token_trajectory",
        "events",
        "tool_counts",
        "file_reads",
        "hit_limit",
        "final_text",
    ],
)
```